**Turns end abruptly during a login outage**

A customer support agent for a furniture store stops mid-morning: turns end with an error, and the developer's first impulse is to discard the affected conversations and start over. The agent runs on a self-hosted Claude Managed Agents server that gets short-lived model gateway tokens through the `oauth_exchange` credential supplier.

That supplier depends on two services: the callback that returns a signed assertion, and the OAuth token endpoint that exchanges it for an access token. When either one fails, the turn ends with a `session.error` event of type `model_request_failed_error`. The session itself stays usable, so the store's conversations don't need to be recreated.

To find the cause, search the server log for a line containing this text:

```text
credential supplier failed
```

That line gives the reason. After repairing the callback or the token endpoint, the developer can carry on in the same sessions.